**I checked Claude Code's temp folder and found no symlinks and nothing moved, yet I still get "task output swap refused". Can it be a false alarm?**

It can, if your Claude Code version is older than v2.1.260. The `task output swap refused` result normally means that the file holding a Bash command's output, kept under Claude Code's temp directory, is no longer the file Claude Code created. Releases before v2.1.260 sometimes produced it with no link or moved directory present at all.

Upgrading to v2.1.260 or later is the fix for that case. If you already run one of those versions, restart Claude Code with the environment variable `CLAUDE_CODE_TMPDIR` pointing at a fresh directory.